**Avoiding an allow and a deny for one document (Inference hooks file checks, beta)**

Contradictory verdicts on a single document are avoidable if the AI security server decides purely from the request in front of it. The risk exists because Inference hooks, a Claude Enterprise feature, can ask about one file more than once: attaching a document in a project or a chat may yield two unlinked requests, and a fresh upload of that file yields a new one. For the same reason, a tally of requests isn't a tally of files. Each request is a separate file frame, carrying a distinct `request_id` and needing a separate verdict.